`uncached_input_tokens`, a measurement in Claude API usage reports, overstates what prompt caching can save if it is read alone. Part of that input is payload unique to each request, and unique payload can never cache. To size the caching ceiling (the upper bound on savings from caching), blend the measured figure with a code profile that shows which input is really shared across requests. When the workload is mostly payload, or when it is already well cached, the ceiling is small.